**Apollo Research's held-out re-test of auto mode**

Apollo Research re-tested Claude Code's auto mode after Anthropic had hardened its classifier, the component that reviews each tool call. The re-test used a separate held-out attack set that Anthropic never had access to. Auto mode caught about half of the attacks it had previously missed, and the cost was missing about 2% of attacks it had previously caught. Because it could not tune against that set, Anthropic says the result suggests the hardening generalizes to new attacks rather than patching the specific ones Apollo shared.